Because Claude Code cannot find any files on his workstation, Tomasz has been pasting whole source files of his robotics firmware into the prompt by hand. The workaround is slow, and it may not be needed: the `ripgrep` binary bundled with Claude Code may simply not run on his system, which would leave the Search tool and `@file` mentions unable to find files.

The fix has two steps. First, he installs the `ripgrep` package for his platform, for example on Ubuntu or Debian:

```bash
sudo apt install ripgrep
```

Second, he sets `USE_BUILTIN_RIPGREP` to `0`, which tells Claude Code to use the system `ripgrep` instead of the bundled binary. That variable can go in his shell environment or in the `env` block of `settings.json`.